Mid-conversation system messages and per-message effort (beta) were compared with their cache-invalidating counterparts in an Anthropic Messages API test on Claude Fable 5.1, Claude Opus 5.5, and Claude Sonnet 5.5. The cached conversation held about 100,000 tokens. Editing the system prompt cost about 25 to 50 times what the same text cost as a mid-conversation system message. Changing effort at the top level cost 20 to 40 times the in-message change. In dollars, the system prompt edit reached up to $1.26 USD, the top-level effort change up to $1.02 USD, and either change in a message up to $0.026 USD.